**Q: Our code assumes that server tools like `code_execution` are always finished by the time the Claude API responds. Safe?**

Not always. Server tools are the ones Anthropic runs, and their execution is usually complete on arrival, but two main exceptions exist.

The first is a paused loop. The server-side loop has an iteration limit, and if the model hits it, the response has `stop_reason: "pause_turn"`. Re-send the conversation, including the paused response, so the model can continue.

The second occurs when Claude calls a server tool and a client tool (one your application runs) in the same group of parallel calls. You then get `stop_reason: "tool_use"` and a `server_tool_use` block with no result block yet. The API runs that server tool after you return the client tool results.